Testing a calendar assistant built on Claude through Amazon Bedrock, a QA engineer named Lena feeds garbage into the function that reports the time. She expects a crash and gets her garbage back.

The code under test is a Python tool function, which is executed when Claude needs additional information:

```python
from datetime import datetime, timedelta

def get_current_datetime(date_format="%Y-%m-%d %H:%M:%S"):
    return datetime.now().strftime(date_format)

get_current_datetime("lkajsflkajsfd")
```

The output is `"lkajsflkajsfd"`. The function passes `date_format` straight to `strftime`, and no error is raised for the nonsense format. Had Claude sent that argument, the result would contain no date or time and no sign that anything failed.

Lena can point the developers to the best practice for tool functions: validate inputs, raise an error if they fail validation, and make that error meaningful, since Claude will try the call a second time after an error.